`getMeetingDetails`, the sample function in the partner-built Zoom plugin's meeting-details-with-events guide (anthropics/knowledge-work-plugins), gives special treatment to two HTTP status codes from the Zoom meetings endpoint. A 404 becomes an error saying the meeting was not found. A 401 becomes an error about an invalid or expired access token. Any other error is rethrown unchanged by the last line of its catch block:

```javascript
if (error.response?.status === 404) {
  throw new Error(`Meeting ${meetingId} not found`);
}
if (error.response?.status === 401) {
  throw new Error('Invalid or expired access token');
}
throw error;
```